**Using `ClaudeSDKClient` (Claude Agent SDK for Python)**

`ClaudeSDKClient`, the class for interactive conversations with Claude Code, is opened with `async with` and receives a `ClaudeAgentOptions` object through `options`. Inside the block, `await client.query(...)` sends a prompt, and `client.receive_response()` is iterated with `async for` to read the reply.

```python
async with ClaudeSDKClient(options=options) as client:
    await client.query("Greet Alice")

    async for msg in client.receive_response():
        print(msg)
```